Jonas, a technical writer, wants Claude's last reply visible whenever he composes a prompt in his external editor with `Ctrl+G`. He added the option a colleague mentioned to `~/.claude/settings.json`, yet the editor still opens with nothing except his draft.

The file is the problem. `externalEditorContext` is a Claude Code global config key, and Claude Code ignores it in `settings.json`. There are two places to turn it on. In `/config`, the row is labeled **Show last response in external editor**. To edit a file instead, Jonas puts the key in `~/.claude.json`:

```json
{
  "externalEditorContext": true
}
```

The key is a Boolean that defaults to `false`. Once it is `true`, the editor buffer begins with Claude's previous response as `#` comment lines, which Claude Code strips when he saves.